Not every Claude API application wants several tool calls arriving in a single response, and that behavior can be disabled. Applications that do want it have two things to learn: the execution semantics for those calls, and the rules for formatting results, which keep the parallel calls working. The name for this area of the API is Parallel Tool Use.